Up to two queries may check or fully write up standing results for the final document, but only in the last two rounds of a run. The signal is explicit: the plan brief's first line, 'Step: plan round …', says "one further round" or "the final round", and if it has neither phrase the allowance does not apply. In any other round under the Escalation rule of `/math-proof:siege`, the math-proof plugin's multi-agent skill, verification is confined to one chain check and the audit rule's goal audits, which cover a goal proved and later raised.